Creating an organization in the middle of Linked billing approval doesn't make it billable right away. When the signed-in account is in no Claude Platform organization, the approval page sends the person to the Claude Console to create one and brings them back afterward, through the option **Set up Claude Platform**. Until billing is set up for the new organization, requests billed to it receive `user_profile_not_billable`. Linked billing is in beta on the Claude API.